`/legal-clinic:client-intake` is a skill in the legal-clinic plugin for law school clinics, published in Anthropic's GitHub repository anthropics/claude-for-legal. It runs a structured client intake built from four parts: practice-area templates, cross-area issue spotting, conflict flags and triage classification. The command accepts one optional argument, a hint about the practice area. Its description names three occasions for using it: starting a new client intake, running an intake interview, and writing up a new client's situation.

```
/legal-clinic:client-intake
```